Oliver, a freelance web developer, has Claude Code installed, but something isn't behaving and he can't say what. He has started opening config files one at a time, hoping to spot the fault by eye.

Claude Code has a built-in check for this. As long as the version command works, the `claude doctor` command can produce an automated diagnostic report:

```bash
claude --version
claude doctor
```

The first line confirms the condition: the `claude` command runs. The second generates the report. On macOS, for example, the report can include a warning beginning `macOS Keychain is not writable`. If `claude --version` itself fails with `command not found: claude`, Oliver has a PATH problem to fix first.